Real traffic should wait until a platform has verified its setup of Enterprise Frontier Safeguards (EFS) on Claude Platform. Once a workspace gets a bucket, requests to the Messages API may fail with a 503 error, and the answer is a second attempt a minute later. The name on that 503 error is `storage_not_ready`.